An analytical chemist gets converted output from an unusual instrument and notices that the block for derived values is missing, along with the links from those values back to the raw readings. She asks what could cause that.

It is the expected result when the instrument-data-to-allotrope skill, from Anthropic's bio-research plugin, uses its Tier 2 flexible fallback parser. Tier 2 is meant only for instruments that the allotropy library doesn't support natively. It relies on three techniques: column name fuzzy matching, unit extraction from headers, and metadata extraction from file structure.

The fallback has stated limits. It produces a simplified Allotrope Simple Model (ASM) structure, it does not generate a `calculated-data-aggregate-document` (the part of ASM that holds derived values such as concentrations or ratios), and it does not include full traceability. Native allotropy parsing is the preferred tier and is always tried first.